# How to set three on/off switches on a new Claude Code machine

These steps cover `PATH` handling at install time, image thumbnails, and `/loop` behavior. The first variable belongs in your shell, and the other two can go in a settings file.

## 1. Keep the installer away from your PATH

The Claude Code installer and `claude install` add `~/.local/share/claude/bin` to `PATH` in your shell startup files, or to your user `PATH` on Windows. If you manage `PATH` yourself, set `CLAUDE_CODE_INSTALL_SKIP_PATH` to `1` in the shell before you install. The variable needs Claude Code v2.1.361 or later.

```bash
export CLAUDE_CODE_INSTALL_SKIP_PATH="1"
claude install
```

In Windows PowerShell, the assignment is `$env:CLAUDE_CODE_INSTALL_SKIP_PATH = "1"`.

## 2. Choose whether thumbnails appear

In the Ghostty and Kitty terminals, Claude Code's fullscreen rendering can display image thumbnails. `CLAUDE_CODE_IMAGE_THUMBNAILS` hides them at `0` and shows them at `1`, on v2.1.346 or later.

## 3. Give a self-paced `/loop` one more pass

The `/loop` command runs in iterations. Setting `CLAUDE_CODE_LOOP_KEEPALIVE` to `1` adds one extra iteration to an interactive, self-paced `/loop` when its second or later iteration finishes with nothing scheduled. The first iteration is not covered by that condition.

## 4. Save the session preferences

A shell variable lasts only for that terminal session, whereas values under `env` in `~/.claude/settings.json` apply every time `claude` runs.

```json
{
  "env": {
    "CLAUDE_CODE_IMAGE_THUMBNAILS": "0",
    "CLAUDE_CODE_LOOP_KEEPALIVE": "1"
  }
}
```